Archived, not deleted, is the state in which a Terraform cleanup leaves a Claude Managed Agents agent defined by `anthropic_beta_agent`. An environment defined by `anthropic_beta_environment` is deleted in the same run. These results assume that `deletion_protection = false` has already been applied to each resource, since the default protection stops the run with an error. The command that produces them, under the beta Anthropic Terraform provider, is `terraform destroy`.